**Review targets for `/code-review`**

A target is the text that tells Claude Code's `/code-review` command what to review when you don't want the current branch. You type it after the effort level and any flags, and Claude receives it as the review target. It can be a pull request number, a branch name, a file path, or a Git revision range. One exception applies: with `ultra`, Claude Code reads that text differently.

```text
/code-review high --fix src/auth
```